**I'm matching on `api_key_id` to trace what an Admin API key did through the Admin API, and nothing comes back. What am I missing?**

Two things change for those calls. In the Compliance API Activity Feed, an Admin API key's calls to Claude's Admin API are recorded under activity types other than `compliance_api_accessed`, so drop the `activity_types[]=compliance_api_accessed` filter from your query. The actor fields differ as well: keep the activities whose `actor.type` is `admin_api_key_actor` and whose `actor.admin_api_key_id` matches the key. That identifier has a different prefix from the key's `api_key_id`, so comparing it against the `api_key_id` value won't produce a match.